An encyclopedia project for amateur astronomers generates articles through half-price asynchronous runs in Go. One new run needs a capability that Claude Platform offers as a beta, and the maintainer is searching his existing submission code for somewhere to enable it.

The Claude Go SDK exposes the Message Batches API through two services. Ordinary batches use `client.Messages.Batches`. A batch that needs a beta feature goes through `client.Beta.Messages.Batches` instead, together with the `Beta`-prefixed twin of every batch type:

- `BetaMessageBatchNewParams`, which carries `Betas`
- `BetaMessageBatchNewParamsRequest`
- `BetaMessageBatchNewParamsRequestParams`, whose `Messages` are `BetaMessageParam`
- `BetaMessageBatchGetParams`
- `BetaMessageBatchResultsParams`
- `BetaMessageBatchSucceededResult`

So the maintainer changes the service and the types together for that run. The project's other runs need no beta feature and can stay on `client.Messages.Batches`.